`resume_reason` is an optional string on `SDKResultMessage`, the final result message (`type: "result"`) in the TypeScript Agent SDK. It says why the turn continues one that a restart interrupted. The success arm and the error arm both declare it, so code can read the field without first checking `subtype`.

```typescript
import { query } from "@anthropic-ai/claude-agent-sdk";

for await (const message of query({ prompt: "Hello" })) {
  if (message.type === "result" && message.resume_reason) {
    console.log(message.resume_reason);
  }
}
```